Mei manages releases for a logistics company's driver app and is reviewing a pull request that embeds Zoom meetings. She wants to confirm that the Android build settings match what the meeting library expects before she approves it.

The numbers she needs are in the React Native setup guide of the Meeting SDK skill in the partner-built Zoom plugin, found in the GitHub repository anthropics/knowledge-work-plugins. For the wrapper package `@zoom/meetingsdk-react-native`, the guide reports the Android baseline from the docs as:

```
minSdkVersion = 26
targetSdkVersion = 35
```

The guide lists this baseline among the documented support boundaries that a project should respect. Mei compares the pull request against both values: a minimum SDK version of 26 and a target SDK version of 35.